# Questions about activity that List User Activity does not show

List User Activity (`GET /v1/organizations/analytics/users`) is a beta Claude API endpoint that reports usage per member for organizations on a Claude Enterprise plan, using an API key with the `read:analytics` scope. Some fields cover less than their names might suggest.

**A member works with Gmail and Google Drive files. Why don't the connector counts rise?**
`connector_file_upload_count` and `connector_file_download_count` record completed connector file transfers out of or into any product. Content passed to or from a connector within a tool call is not counted, which excludes the Google Drive, Gmail and Microsoft 365 connectors.

**Can a qualifying transfer still go unreported?**
Yes. When the transfer falls on a day with no other activity from that user, it is not reported.

**Why does a range from 2026-12-01 to year end look low?**
Connector file counts begin on 2026-12-14. A range with an earlier start covers only the days since that date.

**When are the connector counts null?**
They are null for an organization with a customer-managed encryption key, for a row filtered by project, when none of the covered days was measured, and when the value cannot be read for the request.

**Why is the sum of `claude_tag_metrics` different from the `/summaries` figures?**
The per-user field includes Claude Tag activity in Slack only for people who have linked a Claude account. Slack users without a linked account show up solely in the `/summaries` Claude Tag counts.

**Why is `claude_tag_metrics` missing from the response?**
The field is optional, and deployments that do not offer Claude Tag reporting omit it.